The competitive-brief skill in Anthropic's product-management plugin builds a feature comparison matrix, a table that rates competing products on their capabilities, in three steps. The first defines capability areas by grouping features into functional categories that matter to buyers, using the categories buyers evaluate with rather than the company's internal architecture. The second lists the specific features or capabilities to compare under each area. The third rates each competitor, using a consistent rating scale.